`ccr_session_file_added` is a Compliance API activity type, returned by `GET /v1/compliance/activities`, recording that a user added a file to a Claude Code session. `session_id` names the session that received the file. The optional `size_bytes` number gives the file's size in bytes and is omitted if the size is not known. Not every file added to a session produces this activity.